Form Creator is a plugin listed in the Claude marketplace at claude.com/marketplace/plugins/form-creator. It creates Jotform forms and graded quizzes, starting from either a description or a file. To use it with their own forms, users connect their Jotform account, and the plugin then works with the forms that they can access through that account.